While reconciling September's Claude charges, a bookkeeper at an online furniture shop finds a `wrkspc_` value that matches none of the team names on her list. The developer she asks is about to message every project owner to find out who created it.

One API call can answer first. In results from the Usage and Cost Analytics API (beta), the default workspace of a Claude Console organization appears under its own ID in `workspace_id`, and it is easy to miss because List Workspaces skips it without `include_default=true`. The developer passes the unknown ID to Get Workspace and reads the name. If the response contains `"name": "Default"`, the charges belong to the organization's default workspace, and the bookkeeper can label the line accordingly.